The `web_search` and `web_fetch` tools are unavailable to Claude Managed Agents on Amazon Bedrock, and an update whose `configs` entry names one of them gets a 400 error. Those `configs` entries sit inside an agent's tool configurations, of which a request may send up to 256. Adding one configuration means resending the others too, since the submitted array replaces the previous one entirely. The beta Update Agent endpoint receives this array as `tools`; `[]` or null removes all tools, and leaving the field out keeps them.